**Refining a running loop's instructions in Claude Code**

If a bare `/loop` in Claude Code is checking the wrong things, you can correct it without stopping it. Change the instructions in `loop.md`, the Markdown file that replaces the built-in maintenance prompt, and the following iteration uses the new text. Watch the length as you add detail, because anything past 25,000 bytes in `loop.md` is cut off.